The **OTLP endpoint URL** in a Claude OpenTelemetry destination follows three rules. It is the base HTTPS URL of your observability platform's OTLP/HTTP endpoint. It uses a hostname, not an IP address. It leaves off `/v1/traces`, since the Claude API appends that path. A path prefix is allowed, as in `https://gateway.example.com/otlp`. If the destination also has a **Traces endpoint URL**, the API uses that URL instead.